**Adding a second organization to an existing key**

After a meal-kit company buys a small grocery-list app, one developer ends up running two Anthropic organizations on Claude Platform. The first already uses an encryption key in the company's cloud. To reuse that key for the second, he plans to overwrite the identifier on it with the new organization's.

He should add the identifier rather than replace it. With customer-managed encryption keys (CMEK), a key is tied to an organization by carrying its Anthropic organization ID. On Claude Platform and Claude Enterprise, a key shared between organizations carries each organization's ID, so this key needs both.

The ID goes in a key policy condition, a label, or a tag, depending on the key management service (KMS). If the second ID is missing, the key fails Anthropic's check when he clicks **Verify** (**Add** on Claude Enterprise).